# Design Note: Separating Batch Submission from Batch Monitoring (Claude API, Rust SDK)

**Context.** The Message Batches API in the Claude API accepts many message requests as one job, and that job can take up to 24 hours. Our Rust service therefore treats "submit" and "watch" as two stages joined by one saved value, the batch's `id`.

**Entry point.** Both stages use the same handle from the Anthropic Rust SDK, `client.messages().batches()`. Its async methods are `create`, `retrieve`, `results` and `cancel`.

**Submit stage.** A collection of `BatchCreateRequest` values (an array works) goes to `create`. We record the `id` straight away, because the other three methods all need it.

```rust
let batches = client.messages().batches();
let mut batch = batches.create(requests).await?;
println!("Created {}", batch.id); // persist this value
```

**Watch stage.** The service polls until `processing_status` equals `MessageBatchProcessingStatus::Ended`. Each pass sleeps for 60 seconds and then replaces the local `batch` with a fresh copy from `retrieve`, which is why the binding is declared `mut`.

```rust
use anthropic::types::messages::batches::MessageBatchProcessingStatus;

while batch.processing_status != MessageBatchProcessingStatus::Ended {
    tokio::time::sleep(std::time::Duration::from_secs(60)).await;
    batch = batches.retrieve(&batch.id).await?;
}
```

**Dependency.** `tokio::time::sleep` belongs to Tokio's `time` feature, so the project enables it with `cargo add tokio --features time`.

**Abort path.** An operator who submits the wrong set of prompts needs a way to stop the job. The saved `id` covers that case too:

```rust
batches.cancel(&batch.id).await?;
```